One thread at the start of a session, six a few minutes later: the developer of an astronomy club's photo-cataloging tool sees the count climb in her logs, though her code never asked for more.

That growth is how multiagent sessions work in Claude Managed Agents (beta). A session thread is one agent's isolated event stream. The agent that the session runs reports its activity in the primary thread, which is the session-level event stream, so that is where she follows what the cataloging lead is doing.

The other threads are spawned at runtime, when the lead delegates work to subagents. A workflow run, in which a program written by the agent runs many agents in the background, creates threads as well. Her logging should expect new threads to appear mid-session. Subagent threads can be listed and streamed, and each thread of a run can be read.